**What did a rejected MCP tool call look like before SEP-1303?**

In the "before" example of SEP-1303, the Model Context Protocol proposal created on 2025-08-05 and now Final, the model sends a `tools/call` request to `book_flight` with `departureDate: "12/12/2024"`, a date in the past. The server answers with a Protocol Error, which is a standard JSON-RPC error response:

```typescript
response: {
  ...
  error: {
    code: -32602,
    message: "Invalid params"
  }
}
```

Nothing in that response says why the date was refused. SEP-1303 proposed reporting such argument validation failures as Tool Execution Errors instead. A Final SEP is kept as a historical record of the accepted design, so authoritative requirements come from the current MCP specification and its changelog.